**Building a daily briefing app. Can Claude pull today's information and show readers where it came from?**

*I assumed I'd need a scraper plus my own footnoting logic.*

Claude Platform's web search tool covers both jobs. It is a stable tool that gives Claude direct access to real-time web content, so a supported model such as `claude-opus-5-6` can answer with information newer than its knowledge cutoff. The search results are returned in the API response, and the answer includes citations for sources drawn from those results, which gives your app something to display to readers.

In the Messages API, you enable it by adding a tool named `web_search` to the request's `tools`. Claude Managed Agents differ on the point you care about: web search is on by default there, but it comes without `citations`.